To make the Claude API available to a Ruby project, put one line in the project's Gemfile:

```ruby
gem "anthropic", "~> 2.25.0"
```

The first string is the gem's name and the second, `~> 2.25.0`, is the version constraint. The gem that this line declares is the Anthropic SDK for Ruby. Check beforehand that the project uses Ruby 3.2.0 or a later release, since that is the SDK's requirement.